**Q: Our company is on Claude Enterprise (claude.ai), not the Console. What can I manage programmatically, what key do I ask for, and do I have to write raw HTTP?**

You can use the members and invites endpoints and usage and cost analytics (beta). Several endpoints are listed for Enterprise specifically: groups and group members (read and write), custom roles (read only), spend limits, and the Claude Enterprise Analytics API.

Ask your organization's primary owner to create a scoped key in claude.ai with the matching scopes. That key, not an `sk-ant-admin` key, authenticates all of these calls; custom-role reads use `read:members`, for example.

Raw HTTP isn't necessary. Current SDK releases expose the endpoints under `client.beta.organization`, through accessors such as `.rbac_groups`, `.rbac_roles`, `.spend_limits` and `.analytics`.